**When is it safe to execute streamed tool calls?**

Wait for the end of the stream before calling your functions. An agent using strict tool use in the Claude API (`strict: true` on its tool definitions) might see a flight search block close and be tempted to run it at once. That block would not have been safe to run if the stream later produced an `error` event or any stop other than the expected one, and the last call might then be partial. Execute calls only when the stream finishes with `message_stop` and reports the stop reason `tool_use`.